# Design note: initial state, dependencies, and updates for a Claude Code plugin pair

Suppose an author ships two Claude Code marketplace plugins. `deploy-tools` can't work without `secrets-vault`, while `secrets-vault` is set to start disabled. Their `plugin.json` manifests read:

```json
{ "name": "deploy-tools", "version": "1.2.0", "dependencies": ["secrets-vault"] }
```

```json
{ "name": "secrets-vault", "defaultEnabled": false }
```

**Declaring the link.** `dependencies` names the plugins that must be enabled for this one to work. The bare name used here resolves against the marketplace that `deploy-tools` comes from. An entry can also be written `"name@marketplace"` or as an object, `{ "name": "...", "marketplace": "...", "version": "..." }`.

**Starting state.** `defaultEnabled` decides whether a plugin starts enabled when the user has no entry for it in `enabledPlugins`. `deploy-tools` omits the field and gets the default, `true`, unless its marketplace entry sets the field, which overrides the manifest. A user who installs `deploy-tools` and has it start enabled finds `secrets-vault` enabled too. Marketplace dependencies of a marketplace plugin that starts enabled also start enabled, even with `defaultEnabled` set to `false`.

**Later releases.** Two rules limit what an update changes. First, `version` pins the plugin to `1.2.0` until the author edits the string, which Claude Code doesn't check against semver. The field pins nothing for a plugin with a `command` source, one from a marketplace hosted on claude.ai, or one loaded in place from a marketplace added from a local path. Second, a user's `enabledPlugins` entry survives updates once it has been written. Flipping `defaultEnabled` in the next release therefore leaves that existing user's setting alone, so the value needs to be right for the first release people install.